**The whole output limit went to thinking**

Sometimes a Claude API request is demanding enough that thinking takes up all of `max_tokens`, which bounds thinking and text combined, and no room is left for the answer. The reasoning in progress can be carried forward: Claude is able to continue it in another request. The feature that makes this possible is Resumable Messages.